Tools that work at first and stop when the access token expires can point to a blocked refresh. A self-hosted Claude Managed Agents server can't renew the token in an `mcp_oauth` vault credential, which stores OAuth tokens for a Model Context Protocol (MCP) server, unless it's allowed to reach the token endpoint. To keep the agent's access, add that endpoint's exact hostname to `mcp.allowed_hostnames` in the settings file and apply the change.